**Q: A user's projects and scheduled tasks now show up twice after a Claude Desktop update. Her device moved to the Enterprise Admin Console long ago. What happened?**

This matches a change in Claude Desktop 5.1231.0. That release brought over the work of users who had projects, scheduled tasks, or instructions but no sessions. It applies to devices that migrated before 5.1231.0, the first time they start that release or a later one with **Automatically import earlier third-party sessions** on.

Projects and scheduled tasks that she made again in the meantime appear twice. A migrated task that was turned on runs as well as the new task, so have her check for duplicates. The migrated task can also arrive on **Auto** unless `autoModeEnabled` is `false` when the device updates.